No special recovery path applies just because a failed key or bucket belongs to a platform's customer under Enterprise Frontier Safeguards (EFS); it is restored like any other failed key or failed bucket. Finding out about the failure is where the platform has options. Anthropic usually sends an email, which can't be relied on alone, and on Claude Platform the platform can also subscribe to encryption key events and customer-owned storage events.